Kenji is designing a database table for connector approvals and looks for an `id` field in the response to use as the primary key. He finds none.

Approve Connector Request in the Claude Admin API returns a `BetaConnectorRequest` object whose `type` is always `"connector_request"`. The object is not one person's request. It gathers the requests that the organization's current members made for one directory connector. It has no ID of its own and is addressed by `directory_connector.id`, the `mcpd_` ID of the listing, so Kenji keys his table on that value.

```json
{
  "type": "connector_request",
  "directory_connector": { "id": "mcpd_..." }
}
```

Other fields are omitted above. The object comes from the beta Connectors API, which Claude Enterprise organizations can use; Claude Platform (Claude Console) organizations and those with HIPAA readiness enabled cannot.